# Worked example: one plugin's life in the Claude Code VS Code extension

Priya uses the Claude Code VS Code extension and manages plugins through the plugins dialog that `/plugins` opens.

**Install.** She installs a plugin from the dialog. Two of its required configuration options, a text value and a secret, have no default and no value yet, so a form asks for both. The form masks the secret, as it does for sensitive text fields.

**Reconfigure.** A week later she wants to change the text value. Her plugin's row has a **More actions** (three dots) button, so she picks **Configure options** from that menu; on a row without the button, she would click the **Configure options** gear icon. The secret shows **(unchanged)**. She leaves that field blank, which preserves the stored secret, edits the other option, and saves. Her open sessions reload their plugins, and the dialog displays **Restart Claude to apply plugin changes**.

**Turn off.** The project's shared `.claude/settings.json` turns this plugin on. When Priya uses the toggle on the plugin's row in the **Plugins** tab, the extension asks before acting. She selects **Disable for me**, which turns the plugin off for her alone. **Disable for everyone** would have changed the shared file.

**Uninstall.** Months later the plugin is no longer needed. She checks the scope on the row, meaning the level at which the plugin is installed, because the uninstall applies to that scope. Her **New Look** setting is on, so she selects **More actions > Uninstall**. With **New Look** off, she would click the row's trash icon.